Sometimes a tool call in a Claude Messages API conversation is still running and the model has no other work until the result arrives. The API provides a tool for the model to call in that situation. Any request must declare it once its `messages` contain a `tool_result` with `status` set to `running`, or a later result for that same call. To keep `tools` from changing partway through, Anthropic's reference says to declare it from the conversation's first request. The tool is `WaitTool20261101`.